**Claude Code picked the wrong one of my two same-named plugins for hooks. How do I get the other one's hooks running?**

Take the current holder out of the way, then reload. With two enabled plugins from different marketplaces sharing a manifest name, Claude Code runs hooks for only the copy that holds the name. Disable or uninstall that copy, and then run this in your session:

```
/reload-plugins
```

The reload registers the hooks of the copy that remains and clears the note about left-out hooks from the `/plugin` **Errors** tab (a note shown in v2.1.296 or later). One exception applies: if your organization's managed settings turn on the copy holding the name, you can't disable it.